**Q: Can I treat a financial summary from the Harvest plugin in Claude as the final word on whether a project was profitable?**

No. According to the plugin's listing in the Claude marketplace, financial summaries from the Harvest plugin for Claude are not an authoritative statement of project profitability. They are based on the invoice line items that Harvest returns, so a summary reflects those line items. The listing states the caveat in these words: "Financial summaries are based on the invoice line items returned by Harvest; they are not an authoritative statement of project profitability."